**`AUTO_APPROVE` in the MongoDB Atlas fraud-review cookbook**

`AUTO_APPROVE` is a flag in the Claude Cookbook's Python MongoDB Atlas fraud-review example that lets the human gate of a Claude Managed Agents session run unattended, for example in CI. Despite its name, it does not approve every case. A stand-in reviewer concurs with the agent's recommendation, except on the seeded override ID `txn-review-struct`, where it flips the verdict so a differing human decision is visible. With the flag off, a person is prompted inline to approve or reject.

```python
OVERRIDE_IDS = {"txn-review-struct"}

def resolve_human_decision(recommendation, *, auto_approve, override_ids, txn_id) -> str:
    opposite = "reject" if recommendation == "approve" else "approve"
    if auto_approve and txn_id in set(override_ids):
        return opposite
    return recommendation
```